# Worked example: three help desk tickets and the compliance activity feed

An administrator answers three tickets using the Claude Compliance API's `GET /v1/compliance/activities` endpoint.

**"I can't sign in with the email link."**

```http
GET /v1/compliance/activities?activity_types[]=magic_link_login_initiated&activity_types[]=magic_link_login_failed&activity_types[]=magic_link_login_succeeded
```

The feed shows `magic_link_login_initiated`, so the user did request the magic link email, followed by `magic_link_login_failed`. A later `magic_link_login_succeeded` closes the ticket. Had the complaint concerned an integration, the types to check would have been `integration_user_connected` and `integration_user_disconnected`.

**"My request was blocked."** The organization runs Inference hooks, which obtain an allow or deny verdict from its own endpoint. The administrator finds `inference_hooks_request_denied`, meaning inspection denied the request and it was blocked. The other per-request type, `inference_hooks_request_failed_open`, would not explain a block. It describes a request that proceeded without inspection because a verdict was unavailable and the configuration is set to fail open.

**"I never got the meeting notes."** The Claude Meetings assistant attends as a separate participant on a member's behalf and writes its notes to a Claude project.

```http
GET /v1/compliance/activities?activity_types[]=meeting_assistant_started&activity_types[]=meeting_assistant_access_failed&activity_types[]=meeting_assistant_stopped&activity_types[]=meeting_notes_distributed
```

Here `meeting_assistant_started` is present and `meeting_assistant_access_failed`, which signals a refused start or stop request, is absent. A `meeting_assistant_stopped` event follows, and either a member or the service could have caused it. Last comes `meeting_notes_distributed`. Its name does not settle the ticket, since the same type is used when notes could not be distributed, so the administrator reads the activity's additional fields.